Sofia, a QA analyst at a game studio, is writing test cases and wants to look through the versions of saved entries and then open one of them. She assumed the URL would hang off the individual entry, and drafted it that way.

The Claude Memory Stores beta API lays the paths out differently. Memory versions sit directly under the memory store, beside `memories`, and not beneath an individual memory:

```
GET /v1/memory_stores/{memory_store_id}/memory_versions
GET /v1/memory_stores/{memory_store_id}/memory_versions/{memory_version_id}
```

The first request lists memory versions, and the second retrieves a single version. No `memory_id` appears in either path. Sofia's tests need only the `memory_store_id` in the path for the list, and that ID together with a `memory_version_id` for the single retrieval.